A **`tool_use`** block in Claude Compliance API local session messages records a tool invocation the assistant requested. It has `id` (a string such as `toolu_01AbC...`, or null), `name` (the tool invoked) and `input`, which holds the arguments as a JSON-encoded string. When `truncated` is true, `input` was shortened: it is cut mid-document and is not valid JSON. Passing `tool_use_input_max_bytes=-1` requests the server maximum, approximately 1 MiB.

```
GET /v1/compliance/apps/sessions/local/{local_session_id}/messages?tool_use_input_max_bytes=-1
```